**I figured each Claude add-in in Microsoft 365 is its own silo, so after working in Excel I'd have to explain everything again in PowerPoint. True?**

That isn't how Claude for M365 works. Its four add-ins, Claude for Excel, Claude for PowerPoint, Claude for Word, and Claude for Outlook, share conversation state. Because of that sharing, what Claude does in one app is informed by what happened in the others. If you worked through some figures with Claude in Excel and then ask for slides in PowerPoint, Claude's work on the deck is informed by the Excel conversation.